The office manager at a heating and cooling company is preparing for a new technician. She wants him paid correctly and able to open the shop and drive to jobs, and she worries about forgetting something.

Two of the six groups in the hiring-screener skill's onboarding checklist, from Anthropic's Small Business plugin, cover her concerns. The payroll and benefits group lists the employee record, pay rate, pay schedule, classification, tax withholding, benefits enrollment and its deadline, and the start of PTO (paid time off) accrual. The access and accounts group lists email, phone, any software the hire needs, building or shop keys, the alarm code, vehicle assignment and fuel card.

Claude generates the checklist when the owner picks someone, and every line gets an owner and a date, including the benefits enrollment line with its deadline.